Cloud credentials for a Claude Code GitHub Actions run come from an exchange: GitHub issues an OpenID Connect (OIDC) token, and Amazon Bedrock, Google Cloud's Agent Platform, or Microsoft Foundry setups trade it for credentials with the cloud provider. GitHub issues that token only when the workflow holds one particular permission. If authentication to the provider fails, read the workflow's `permissions` block and verify that it contains this line:

```yaml
id-token: write
```